**Q: Can I authenticate the Anthropic Terraform provider with an Amazon Bedrock API key? It seems simpler than dealing with AWS credentials.**

No. Claude Managed Agents doesn't accept an Amazon Bedrock API key. With `platform = "bedrock"`, the provider stops if the `AWS_BEARER_TOKEN_BEDROCK` environment variable is set, so clear it from your shell or CI job before you run Terraform:

```bash
unset AWS_BEARER_TOKEN_BEDROCK
terraform apply
```

For Claude Managed Agents on Amazon Bedrock, the provider signs requests with AWS credentials instead. It gets them from the default AWS credential provider chain or from the profile in `aws_profile`, and they must belong to the account set in `aws_account_id`.